# Permissions checklist for the cloud identity of a self-hosted Claude Managed Agents server

When a self-hosted Claude Managed Agents server calls Claude through a cloud provider, the identity it authenticates as must be allowed to call the models. Hand the matching list to whoever administers the cloud account.

## Amazon Bedrock (`inference.provider: bedrock`)

- [ ] Each model that agents use is enabled in the AWS account.
- [ ] The signing identity holds `bedrock:InvokeModel` and `bedrock:InvokeModelWithResponseStream` on the models and inference profiles in use.
- [ ] It also holds `bedrock:ListFoundationModels` and `bedrock:ListInferenceProfiles` on resource `*`, unless `inference.list_models` is `false`. These two actions let the server read Bedrock's model lists so that agents can use a model newer than the server's release.

## Claude Models on Google Cloud (Google managed) (`inference.provider: vertex`)

- [ ] Google Application Default Credentials resolve to the intended identity, either through the file named by `GOOGLE_APPLICATION_CREDENTIALS` or through the service account attached by Compute Engine, Cloud Run, or GKE.
- [ ] That identity has `roles/aiplatform.user` on the project.
- [ ] The `aiplatform.googleapis.com` API is enabled in the project, along with the Claude models in use.

## Microsoft Foundry with Microsoft Entra ID (`inference.provider: foundry`)

- [ ] `ANTHROPIC_FOUNDRY_API_KEY` is not set, so the server requests an Entra ID token.
- [ ] The identity is a service principal, a managed identity, or a workload identity on Azure Kubernetes Service.
- [ ] For a service principal, `AZURE_TENANT_ID`, `AZURE_CLIENT_ID`, and `AZURE_CLIENT_SECRET` are all set.
- [ ] An Azure role on the Foundry resource allows the identity to call the resource's model deployments.